Claude Platform on AWS requires a Claude Managed Agents (beta) session to reauthenticate 6 hours after the last user event. If that happens before an MCP Task (a long-running MCP call) ends, the session goes idle with an error and the script doesn't get the result. Sending a `user.message` before the 6 hours pass avoids this. The message doesn't reauthenticate a subagent's thread, so run long MCP Tasks on the primary thread.